**Lecture notes: four questions about a broken thinking block, and which instrument answers each**

Claude Fable 5.2, Claude Mythos 5.2, Claude Fable 5.1, Claude Mythos 5.1, Opus 5.5+, Sonnet 5.5+ and Claude Haiku 5.5 bind every `thinking` block to the conversation before it. The request field `thinking.block_binding.prefix_mismatch_behavior` says what follows a mismatch: "error" rejects the request, and "drop_block" removes the block.

**1. Is anything broken, and where?** Ask `/v1/messages/count_tokens` in `error` mode. The endpoint applies the same check as `/v1/messages` and returns the same 400, with the diagnosis header when that header is present. It is free and samples nothing, which makes it the cheapest first pass. One side effect matters in production: code that counts tokens ahead of every request sees the 400 at the counting step.

The mode is important. Under "drop_block" the counting call succeeds with a 200 and simply omits the failed block from the total.

**2. How many blocks were lost?** Counting cannot say, because it returns no `input_transformations`, the array on a Messages response that lists each dropped block. A billed `/v1/messages` replay is needed.

**3. What changed in the request?** The `anthropic-thinking-prefix-mismatch` response header, if it appears, has `pattern` and `changed_validated` fields that point to a place in the request. Anthropic has not published this header and may change or stop it, so it serves only as a hint. A diff of two consecutive requests shows the actual change.

**4. Which code did it?** No API response answers this. The array, the header and the 400 text all describe the request, and none names a line of the application. A scan of the code base finds the author of the edit.